# Decision guide: policies and resources for per-team billing with Claude apps gateway on AWS

This guide assumes Claude apps gateway fronts Amazon Bedrock for Claude Code, with one model id per team mapped to a tagged application inference profile. Identity provider (IdP) groups are matched to policies under `managed.policies` in `gateway.yaml`.

## Choosing a policy layout for someone on two teams

| Layout | Result with default matching |
|---|---|
| The developer is in `team-platform` and `team-data` only, and `team-platform` is listed first | The first match wins. They get the platform policy and can't use `data-claude-opus-4-8`. |
| One policy lists both groups in `groups` and allows both ids | All members of both teams can charge either team's profile. |
| A pair group such as `team-platform-and-data` has its own policy, listed first, allowing both ids | Only members of the pair group choose the billed team, session by session. |

The third layout is the one to use when a specific developer splits time between teams and everyone else should stay pinned to their own team's id. The second suits only the case where cross-billing by anyone in either team is acceptable.

## Choosing a resource for nearby needs

- **Load testing the gateway.** Claude apps gateway includes a load-test mode, which exercises a gateway without calling a model provider.
- **Deployment patterns for other AWS environments.** AWS maintains samples for a range of customer environments at https://github.com/aws-samples/anthropic-on-aws/tree/main/claude-apps-gateway.
- **Spend per person in AWS billing.** Setting `assume_role` with `session_name: email` on the Bedrock upstream attributes requests per developer. It requires a gateway running Claude Code v2.1.281 or later, and it combines with per-team profiles.